A freelance photographer noticed something odd in the Claude app on her iPhone. Adding a shoot to her schedule went through with no request for access, but asking "When am I free this week for a 30-minute meeting?" brought one up.

Permission requirements in Claude for iOS vary by feature. Reading the calendar requires permission, while writing calendar events can use the system UI without permission. Finding free time means reading her calendar, which explains the prompt.

She will see requests in two more places. Location and Maps require permission when Claude needs to access her location, for example to find coffee shops within walking distance. Reminders prompts her when Claude needs to access her reminder lists. These features work on all Claude plans, except that members of Team or Enterprise plans can't access the location tool at this time.